Swapping the model for one Claude Managed Agents session also drops the effort level configured on the agent. In the Python override below, the session runs at the default effort level of `claude-opus-5-6`, whatever the agent specified:

```python
agent={"type": "agent_with_overrides", "id": agent.id, "model": "claude-opus-5-6"}
```

The cause is full replacement of the agent's `model` object. A session that needs a particular level must state it as `effort` within the override's `model` object, where an unsupported level for that model produces a 400 error.